A finance controller opens a modernization plan, sees "L" beside a phase, and asks how many weeks that means. It means none. The code-modernization plugin's modernize-brief command writes every phase in this exact shape, because the build commands and the progress pane read it:

```
#### Phase N — <name>
Command: /code-modernization:modernize-transform | -uplift | -reimagine      (exactly one)
Modules: <module ids exactly as in topology.json, comma separated>
Scale: S | M | L | XL
Risk: <level>; <top 2 risks and mitigations>
Entry criteria:
- [ ] <a condition that can be checked>
Exit criteria:
- [ ] <a condition that can be checked>
```

Scale is a T-shirt size anchored to the phase's share of the assessment's complexity index. It ranks phases against each other and is not a duration. The brief states no person-months, weeks, dates or delivery estimate, on the stated ground that agentic work does not follow human-team productivity.